Setting an enormous thinking budget as a stand-in for "unlimited" fails on the Claude API. When an extended thinking request carries the interleaved thinking beta (`interleaved-thinking-2025-05-14`), the budget can equal the model's context window size but cannot pass it. Lowering `budget_tokens` to that size or less resolves the resulting 400 `invalid_request_error`, which reads:

```text
`thinking.budget_tokens` should not exceed maximum possible tokens in the context window.
```